**Q: Is it true that a Claude plugin can run as an agent in monday.com, say for a legal team?**

Yes. monday.com offers Pre-built Agents, available in the monday Agents Store, which turn Claude plugins into specialized teammates. An August 2026 claude.com article gives that very case: a legal team can run a legal plugin as an agent inside its own workflows. Finance teams can do the same with theirs. Pre-built Agents are one of four ways customers use Claude inside the monday platform, next to monday Agents, Bring Your Own Agent (BYOA), and the Claude Coding integration.